`MCP server URL host "{host}" is not allowed` is the message on the `400` error that self-hosted Claude Managed Agents returns at save time. It means that the agent's Model Context Protocol (MCP) server URL points to a host missing from the allowlist. To resolve it, add the exact hostname to `mcp.allowed_hostnames` in the settings file, apply the change, and save the agent again.